`cma-dispatcher` is the dispatcher program for Claude Managed Agents (CMA) sandboxes on Kubernetes, and it runs once per CMA environment per Kubernetes namespace. It polls the environment's work queue using the environment key. Each session gets its own sandbox pod, provisioned through Kubernetes Agent Sandbox. The dispatcher hands that pod the work item's secret payload, which embeds the session-scoped token, and it acks (acknowledges) the work item only after the pod has collected it.